**The `url` field of a managed MCP server**

In Claude Desktop on 3P, the `url` field of a `managedMcpServers` entry should hold the server's final address, the one reached after any redirect, including a trailing slash if the address has one. For a server whose final address ends in a slash, the entry reads:

```json
{
  "name": "ticketing",
  "transport": "http",
  "url": "https://tickets.example.corp/mcp/"
}
```

Setting `url` this way is the fix when the connection test for the organization-deployed server reports that redirects are not followed.